# Interim and Final Captions in the Zoom Video SDK for Web

Live transcription in the Zoom Video SDK for Web produces two kinds of result, and an application treats them differently. Both arrive through one event, `caption-message`, which code subscribes to with `client.on('caption-message', ...)`. The payload contains eight fields: `msgId`, `text`, `userId`, `displayName`, `source`, `language`, `done` and `timestamp`. Two of them describe the speaker (`userId` and `displayName`), `language` holds a language code, `timestamp` is a Unix timestamp, and `source` tells whether the text is a 'caption' or a 'translation'.

The field that separates the two kinds of result is `done`. When it is false, the text is an interim result, and the interface should update it in place. When it is true, the transcription is final and should be displayed permanently.

The transcription guide in the Zoom plugin, a partner-built Claude plugin in the anthropics/knowledge-work-plugins repository, shows one way to implement this rule in an example class named `TranscriptionManager`. The class holds final results in an array and interim results in a Map. The Map key joins the speaker's ID and the source, so one speaker's caption and translation occupy separate entries.

```javascript
handleCaptionMessage(payload) {
  const { userId, displayName, text, done, source, timestamp } = payload;
  const key = `${userId}-${source}`;

  if (done) {
    this.interimMap.delete(key);
    this.transcriptions.push({
      userId, displayName, text, source, timestamp, isFinal: true,
    });
  } else {
    this.interimMap.set(key, {
      userId, displayName, text, source, timestamp, isFinal: false,
    });
  }

  if (this.onTranscriptionUpdate) {
    this.onTranscriptionUpdate(this.getAllTranscriptions());
  }
}

getAllTranscriptions() {
  const interim = Array.from(this.interimMap.values());
  return [...this.transcriptions, ...interim];
}
```

Every new interim result overwrites the entry under its key. A final result removes the key and appends the text to the final list. The update callback, `onTranscriptionUpdate`, then receives the final transcriptions first and the current interim ones after them.